An integration that already creates Claude Managed Agents sessions sends the beta header `managed-agents-2026-04-01`, and it might seem natural to reuse that value when adding memory curation. On its own, though, that header doesn't grant access to dreams, the research preview jobs that rebuild an agent's memory store from earlier transcripts. Dream endpoints have a header requirement of their own, and the value they need is `dreaming-2026-04-21`.